A release manager has a long checklist that matters only on release days. She wants Claude Code to have it available without carrying the whole text through every session.

A skill fits. Claude Code skills live in `.claude/skills/` as folders of instructions, scripts and resources that Claude loads dynamically. Each one has a `SKILL.md` file containing a name, a description and a body. Anthropic's June 18, 2026 article on steering Claude Code recommends them for procedural workflows such as deploy or release checklists.

The context cost is low because only the name and description load at session start. The full body loads when the skill is invoked, either through a slash command (as with `/code-review`) or by auto-matching the task. The manager creates a folder, names and describes the skill in `SKILL.md`, and writes the checklist as the body.